At a language school, instructors are supposed to open their own online classes from the school's phone app, but one instructor's class never begins. Amara, the school's only engineer, has to work out why hosting fails.

The app is built on the Zoom Meeting SDK for React Native, and the call that fails is `startMeeting`. The Zoom plugin in Anthropic's knowledge-work-plugins repository has a React Native troubleshooting guide with two checks for this failure, and both concern the ZAK, the token passed as `zoomAccessToken`.

First, the guide says to verify that `zoomAccessToken` is present and unexpired. Second, it says to ensure that the host account and meeting ownership match the ZAK context. Amara confirms that the token reaches the call and is still valid, then checks the instructor's account and the meeting's owner against that ZAK.